`*.claudemcpcontent.com` is the allowlist entry that permits interactive tool-result widgets, such as the MCP Apps offered by some connectors, to load in Claude Desktop and claude.ai. Keep the leading wildcard when adding it to a proxy or firewall rule. The widgets are served from generated subdomains of `claudemcpcontent.com`, and the wildcard is what lets the rule cover them.